**`sandbox.filesystem.allowWrite` and sensitive home folders**

`sandbox.filesystem.allowWrite`, placed in user or managed settings, can allow Claude Code's sandboxed commands to write to some of the sensitive home folders that are closed to them by default. The default dates from Claude Code 2.1.326 (November 16, 2026), which stopped sandboxed commands on macOS, Linux and WSL from writing to some sensitive home folders. Only some of those folders can be allowed with the setting.